**Q: Curious about history: what did Anthropic's first-place coding configuration look like in August 2026, and what did it cost?**

It was a two-model pairing. Claude Opus 5 acted as the executor, the model carrying out each task, and consulted Claude Fable 5.1 as an advisor. The advisor was a pre-release snapshot of Fable 5.1, not the released model.

The pairing ran August 24 to 25, 2026, on Anthropic's internal agentic-coding benchmark of 370 test-graded repository tasks, with five attempts per task. It cost $6.21 USD per attempt and was the most accurate configuration measured at that time. Keep that time qualifier when citing the result, since Claude Opus 5.5 was measured on the same benchmark later, in September 2026.